**Q: Our team writes in several languages. Where do the Claude Tag endpoints live on the SDK client in each?**

The Claude Tag API is a beta for Claude Enterprise organizations that manages Claude Tag in Slack. Every SDK puts it under beta, then organization, with casing that follows the language. The base form is `client.beta.organization.claude_tag`, and these languages spell it differently:

| Language | Path |
| --- | --- |
| TypeScript | `client.beta.organization.claudeTag` |
| C# and Go | `client.Beta.Organization.ClaudeTag` |
| Java | `client.beta().organization().claudeTag()` |
| PHP | `$client->beta->organization->claudeTag` |
| Rust | `client.beta().organization().claude_tag()` |

Watch Java and Rust when porting code. Both chain method calls, but Java ends in `claudeTag()` while Rust ends in `claude_tag()`.